When several instances of a webhook server run at once, idempotency (not acting twice on a retried event) calls for a record of event IDs held outside any single process. Anthropic's quickstart that connects Slack @mentions to Claude Managed Agents keeps that record only in memory, so its `skill.md` recommends Redis or a database for multi-instance production use. The structures to swap out are the `seenEventIds` Sets in the `managed-agents/slack` bridge of the anthropics/claude-quickstarts GitHub repository.